A chat app can run without a database when the agent platform already holds the state. Listing and creating conversations can go through `GET/POST /api/sessions` to `/v1/sessions`, and replaying a transcript can go through `GET /api/history` to `/v1/sessions/{id}/events`. On the SDK side, `sessions.list` fills the sidebar and `sessions.events.list` supplies the replay. Nothing needs to translate between chat IDs and session IDs, because the two are the same value. Anthropic's Chat SDK × Claude Managed Agents quickstart, a browser research analyst, is built this way.